Global, multi-region and regional endpoints are all options for developers who reach Claude through the Google managed offering on Google Cloud. Lifecycle dates on that offering are determined by the platform itself, which means Anthropic's own retirement dates should not be assumed to apply there. The full name of the offering is Claude Models on Google Cloud (Google managed).